**Worked example: one developer's prompt becomes a team's Claude Code skill**

Priya keeps a note with her team's pull request conventions and pastes it into Claude Code whenever she asks for a pull request description. Her teammates paste their own versions of the note.

*Step 1: write it down once.* Priya moves the guidance into a skill, written in a SKILL.md file. Claude Code reads a skill automatically when a request matches, so the pasting stops and the conventions are applied the same way each time.

*Step 2: organize it as it grows.* Over the following weeks the team adds more conventions, and the skill becomes large. For larger skills, Claude Code users have three organizing techniques available: progressive disclosure, reference files, and executable scripts. Priya restructures the skill with them.

*Step 3: share it.* The skill helps the team only if her teammates have it too. Claude Code skills can be shared through four channels:

- project repositories
- plugins
- enterprise managed settings
- custom subagents

The conventions belong to one codebase, so Priya shares the skill through the project repository.

*Where the team ends up.* Priya started with a single SKILL.md and now has the beginnings of a skills-based workflow. The Claude Academy course "Introduction to agent skills" follows the same arc, taking a learner from a first SKILL.md to a full workflow that keeps Claude consistent, context-efficient, and aligned with the team's standards.